A salon owner has just agreed to a list of shampoos and dyes to reorder from two distributors, and she wonders whether the orders have already gone out. In the `restock` skill of Anthropic's Small Business plugin, they haven't. In Step 2, the companion skill `inventory-planner` drafts one purchase order (PO) per vendor for the approved lines, plus an email written in her voice. Both wait for an explicit yes that is separate from her approval of the buy list, and the skill tells Claude to state the vendor, the line items and the total before asking. The two approvals are kept apart because they are different decisions: approving the list agrees on what to order, while sending the PO commits the money and spends the vendor relationship.